**A one-line advisor upgrade that empties the transcript**

A team stores each piece of advisor guidance in a debugging transcript by reading `.text` from every result of the Claude API's beta advisor tool. After the advisor is upgraded from Claude Opus 4.8 to Claude Opus 5.6, the stored guidance disappears. Claude Opus 4.8 answered in plaintext as `advisor_result`, whereas Claude Opus 5.6 answers with `advisor_redacted_result`. The advice still exists inside the `advisor_tool_result` block, but the application can only send it back on later turns, because the field holding it is the unreadable `encrypted_content`.